**Two project variables set at once: which one counts?**

A container may define one project for general Google tooling and a different one for Claude. On Claude Models on Google Cloud (Anthropic managed), the beta SDK clients prefer the Claude-specific variable. With the exports below and no constructor value, the project is `claude-prod`.

```bash
export GOOGLE_CLOUD_PROJECT=shared-infra
export ANTHROPIC_GOOGLE_CLOUD_PROJECT=claude-prod
```

A project passed to the constructor would beat both. If both variables were missing too, the client would take the project reported by Application Default Credentials, provided the credential type carries one. So `ANTHROPIC_GOOGLE_CLOUD_PROJECT` ranks second and `GOOGLE_CLOUD_PROJECT` third.